**A colleague says Enterprise Frontier Safeguards is incompatible with every other Anthropic access program, so we'd have to leave the Cyber Verification Program first. True?**

Your colleague is overstating it. Enterprise Frontier Safeguards (EFS, in beta) can be combined with the Cyber Verification Program, so you don't have to leave that one.

The restriction is real for some other Anthropic access programs, which can't be used together with EFS. Give your Anthropic account team or Anthropic support the list of programs your organizations use. One separate limit applies if you're applying from a software vendor's link: the data retention exemption available that way doesn't cover Cyber Verification Program requests.